An organization whose members use Claude Code through Claude Enterprise gets zero data retention (ZDR) from an offering of its own, distinct from the Claude API's Legacy ZDR arrangement. Coverage depends on Anthropic having turned that offering on for the organization in question. Its name is ZDR for Claude Code on Claude Enterprise.